Typically 1-5 business days, the normal processing cycle, is how long certain reconciling items should take to clear, and they call for no adjusting entry. A check awaiting bank clearance fits here, as does a deposit awaiting bank credit, a transaction posted in one system that has yet to interface to the other, and a transaction still pending approval to post. Anthropic's finance plugin, in anthropics/knowledge-work-plugins, groups these four under Category 1, Timing Differences, in its `reconciliation` skill.